The message on screen says the workspace isn't approved to use External Storage, and a developer at a textile mill wonders whom to chase. His fabric-defect reporting tool runs on Claude, and he is pointing its workspace at the mill's own bucket.

That message accompanies the 400 error `grant_required` on the Admin API attach request for customer-owned storage in Enterprise Frontier Safeguards (EFS, in beta). The first stop is inside the company: an Organization Admin must have accepted the EFS and Enterprise Data Controls terms. With that confirmed, he asks the Anthropic account team to have the workspace approved and sends the request again.

One more `grant_required` straight after approval is no cause for alarm, because a new approval can take a short while to reach the API. He resends, and he goes back to the account team if the error keeps coming.